The Anthropic–HCLTech partnership was built to put Claude into high-stakes work with controls designed for the environments where that work happens, according to Anthropic's announcement of October 21, 2026. Anthropic said that in the industries HCLTech serves, such as financial services, manufacturing, and life sciences and healthcare, a mistake is expensive and every change needs to be reviewed, logged, and approved.